**Q: A coworker mentioned that Claude Code has some tool for following what a background script is doing. What's it called, and which release brought it in?**

Your coworker means the Monitor tool, which arrived in Claude Code 2.1.98. The changelog entry for that release reads: "Added Monitor tool for streaming events from background scripts". Its job is to stream the events that come from a script running in the background. The name to look for is Monitor, and 2.1.98 is the version in which Anthropic added it to Claude Code, its agentic coding tool for the terminal.